**Claude Code Plugin System (2.0.12)**

The Plugin System is the extension mechanism that Claude Code, Anthropic's agentic coding tool for the terminal, released in version 2.0.12. It extends Claude Code with custom commands, agents, hooks and MCP servers obtained from marketplaces. The same release added slash commands for working with plugins:

```
/plugin install
/plugin enable/disable
/plugin marketplace
/plugin validate
```

The first three entries handle plugin management. The last, `/plugin validate`, checks a plugin's structure and configuration.